On a newsletter-drafting service written in Python, Claude saves each draft by calling a function that takes the full article as an argument. The editor wants to watch the article appear as Claude writes it. Since the text is a tool argument and not a chat reply, the developer is considering asking Claude to print the article first and save it afterwards.

Eager input streaming covers this directly. It makes a tool's input stream while the model generates it. With the Python SDK's beta tool runner, which is started through `client.beta.messages.tool_runner(...)` and streams when given `stream=True`, the option goes on the tool's decorator:

```python
@beta_tool(eager_input_streaming=True)
def save_draft(title: str, body: str) -> str:
    """Save a newsletter draft."""
    ...
```

Declared this way, the `body` text streams as it is produced. One consequence comes with it: under eager streaming, the Claude API server no longer validates the tool input.